**Two things a Controller does in Claude for Work**

As the data Controller, a Claude for Work customer on the Team or Enterprise plan has control over who can be a member of its team. The same role has the customer providing Anthropic with instructions for how submitted data can be used. "Controller" is the designation that Anthropic's Commercial Terms of Service give the customer for data submitted by its Users, while Anthropic acts as the Processor of that data.